**`"hook"`, `"user_permanent"` and `"user_temporary"`**

These are `source` values on `claude_code.tool_decision`, the OpenTelemetry event that Claude Code logs for tool permission decisions.

- `"hook"` means a `PreToolUse` or `PermissionRequest` hook returned the decision.
- `"user_permanent"` means the user chose a "Yes, and don't ask again" option at a permission prompt, which saves an allow rule to personal settings.
- `"user_temporary"` means the user chose "Yes" for a one-time approval, or granted access for the rest of the session on a file edit or read prompt.

Claude Code treats both user values as accepts.